**Shortest PHP call to swap new OAuth tokens into an existing Managed Agents vault credential?**

Call `$client->beta->vaults->credentials->update` in the Anthropic PHP SDK. A vault in Claude Managed Agents holds MCP server credentials, and this method rotates one of them, for example after a token refresh. The credential ID is the first, positional argument, followed by the named arguments `vaultID` and `auth`:

```php
$client->beta->vaults->credentials->update(
    $credential->id,
    vaultID: $vault->id,
    auth: [
        'type' => 'mcp_oauth',
        'access_token' => 'xoxp-new-...',
        'expires_at' => '2026-05-15T00:00:00Z',
        'refresh' => ['refresh_token' => 'xoxe-1-new-...'],
    ],
);
```

The `auth` array carries the `type` plus the new values: access token, expiry and refresh token. It doesn't repeat `mcp_server_url`, the token endpoint or the client settings from when the credential was created.